Medgate's Claude Code pilot produced four headline results, according to Anthropic's case study on the telemedicine provider. Test case development was up to 80% faster. Delivery time fell by 50-99% for some development features. Bug resolution was 90% faster through automated root cause analysis. Code quality improved by 50% with AI-enhanced reviews of pull requests (PRs). All four figures refer to the pilot phase.